Bringing up the local tunnel stack and inspecting it takes three commands in the quickstart for MCP tunnels, a research preview on Claude Platform. The first starts the containers, the second searches the proxy's logs, and the third searches the logs of `cloudflared`. In Windows PowerShell they read:

```powershell
docker compose up -d
docker compose logs mcp-proxy | Select-String "route configured"
docker compose logs cloudflared | Select-String "Registered tunnel connection"
```

The macOS and Linux version differs in one word per log command: it pipes to `grep`, where PowerShell pipes to `Select-String`.